**Escalation ladder: code first, Console second, user third**

One way to organize unlinking in an app that uses Sign in with Claude (Beta Service) is to try each route in turn until the user's sign-in connection, the lasting link to their Claude account, is gone. An unlink at any rung is permanent.

**Rung 1: the revocation endpoint.** This needs the user's newest refresh token, the client ID, and client authentication. In Python with `httpx`:

```python
import os
from pathlib import Path

import httpx

assertion_file = Path(os.environ["CLIENT_ASSERTION_FILE"])

response = httpx.post(
    "https://auth.claude.com/v1/oauth/revoke",
    json={
        "token": os.environ["USER_REFRESH_TOKEN"],
        "client_id": "clid_01ABcDeFgHiJkLmNoPqRsTuV",
        "client_assertion_type": "urn:ietf:params:oauth:client-assertion-type:jwt-bearer",
        "client_assertion": assertion_file.read_text().strip(),
    },
    timeout=10,
)
if not response.is_success:
    raise RuntimeError(f"Revoke failed: {response.status_code}")

if not response.json()["revoked_connection_ids"]:
    print("Nothing was unlinked; escalate if the link might be active")
```

A body like `{"revoked_connection_ids": ["ocon_01HV9Z"]}` means the job is finished. An empty list means this request ended nothing, perhaps because the connection was already over or because the token doesn't meet the sign-in revocation rules. Move on if the link might still be active.

**Rung 2: the Claude Console.** Someone with the Admin role opens the OAuth app and works by connection ID. On **User events**, they find the user's `sub` (an ID token claim) and copy the most recent **Connection ID**. On **Overview**, they find the matching row, select **Unlink** from its menu, and confirm.

**Rung 3: the user.** When the ID can't be found, ask the user to unlink on claude.ai. The control is in **Settings > Account** under **External apps you signed in to with Claude**.